INC-2008 is a fictional test fixture in the anthropics/oncall-kit repository that models how to triage a `ci-failure-rate` alert, a signal about failures in continuous integration (CI). The invented responder first scopes the failure rate by pipeline over 6 hours against yesterday:

```
sum(ci.test.failures) by (pipeline)
```

She then checks the releases feed and merges to `ci/` paths in the last 2 hours, and reads one full failure log from the log store, not just the summary. The root cause is a bumped shared fixture dependency that caused failures across repos. She pins the dependency and resolves at +37m, once metrics are back to baseline.